# Decision guide: should your organization set `DISABLE_TELEMETRY` for Claude Code?

`DISABLE_TELEMETRY` is an environment variable that stops Claude Code from sending operational telemetry to Anthropic. Administrators can set it to `1` in the `env` block of managed settings, the policy an organization deploys to its developers. The questions below cover what changes once it is set.

**Does anyone rely on the organization's analytics dashboard?** The dashboard is fed by usage data that Claude Code sends. With telemetry off, Claude Code no longer sends that data for any developer the policy reaches. If the dashboard matters to your team, count this as a cost of the change.

**Is it acceptable to stop feature-flag fetching?** The variable has a second effect beyond telemetry: it also turns off feature-flag fetching for the same developers.

**Do you use customer-managed encryption keys and route Claude Code through a gateway?** When both conditions hold, those gateway sessions need `DISABLE_TELEMETRY` set, so the variable is not merely a preference for them.

**Will developers be prompted?** They will not. A value of `1` takes effect with no approval dialog shown to the user, so tell developers separately if you want them to know about the change.

If you go ahead, deliver the variable through MDM (mobile device management) or a managed settings file on developers' machines. A value placed only in server-managed settings, delivered from the claude.ai console or a gateway, does not reach sessions that skip those settings.